Sunil's feature touches both an API repository and a front-end repository, so his cloud session in Claude Code on the web includes the two. Each has a file with the same name. When reviewing, he wasn't always sure which one he was reading, and he typed the repository's name into every comment on the diff.

Claude Code 2.1.334 (December 1, 2026) improved cloud sessions with several repositories. The Changes pane named the repository and could switch it, so Sunil can see which one's changes are on screen and move to the other from that pane. Diff comments usually told Claude which repository they referred to.

"Usually" is the limit to remember: the repository wasn't passed along in every case. Where two files share a name, Sunil may still want to name the repository in his comment.